**Q: I'm looking at the Linear × Claude Managed Agents bridge in anthropics/claude-quickstarts. Surely it needs a database to remember which Linear conversation each Claude session belongs to?**

It doesn't need one. The bridge in `managed-agents/linear` is a stateless webhook bridge, with no database and no mapping table. When Linear sends an `AgentSessionEvent`, the bridge creates a Managed Agents session and attaches routing metadata to it (`linear_session_id` and `linear_org_id`). Claude then runs until the session is idle on Anthropic's infrastructure, and the `session.status_idled` webhook signals that the run is done. The bridge retrieves the session, reads the metadata, and posts the reply to Linear with `createAgentActivity`. That session metadata is the only routing state.